**Q: Who ran the Claude Code versus Codex prompt injection test, and how big was it?**

Anthropic commissioned it from a third party, Trajectory Labs. The firm tested different models within the latest publicly available versions of Claude Code and Codex as of July 17, 2026. It used 72 indirect prompt injection scenarios that were held out from Anthropic, and each scenario was tested 10 times, for 720 attempts. Prompt injection attacks try to force an agent to deviate from its user's instructions. The scenarios carried serious stakes: outside a testing environment, a successful attack would result in irreversible actions that could harm the user, such as sensitive-data exfiltration, financial fraud, or credential phishing.